**Fact-checking drafts with Claude's web search**

*Q: We publish articles full of figures and references to regulations. Could Claude check them automatically, and can we treat whatever it confirms as settled?*

A: Yes to the first part, no to the second. Web search is a server tool on Claude Platform, run by Anthropic, that searches the internet and returns cited results. In a production app it can drive a fact-check endpoint that takes a draft and verifies each numeric and regulatory claim against the live web, and you don't need to build a crawler for it. The limit is that a claim finding support on the internet doesn't make it true. Always double-check Claude's work instead of treating a confirmation as final.